A QA tester on a consumer electronics help bot notices an answer built on odd web pages. The bot is a Python app using Claude on Google Cloud's Vertex AI, and she wants to know which words Claude actually typed into its online lookup. So far she has been guessing by running similar phrases in her own browser.

The response from Claude's built-in web search tool already records this. Among its blocks, the `ServerToolUseBlock` shows the exact search query Claude used, so she can read the query instead of reconstructing it. A second type, the `TextBlock`, holds Claude's explanation of what it is doing.

Reading the two together gives her Claude's own account of the step from the `TextBlock` and the literal query from the `ServerToolUseBlock`, and she can paste both into her bug report.